**Code review: a router wrapper that cleans up history**

*Change under review.* A wrapper around the Claude API detects when the responding model differs from the last one. It then deletes all thinking blocks, regenerates the system prompt and starts a fresh history for that model. The conversations run on Claude Opus 5.6 and Claude Sonnet 5.6, which both have preserved thinking, the feature that determines which returned thinking blocks a model can use.

*Comment 1: keep the thinking.* The API already drops, per request, any block the current model can't use. It never alters your messages, and a drop isn't counted as a change to the conversation, so blocks from both models remain valid. Deleting them in our code is what would make the loss permanent.

*Comment 2: keep one history.* A router, a fallback after a refusal, or a server-side fallback can change the model without our involvement, and another provider's model can take a turn. In each case we should go on sending the whole conversation. A turn containing a `fallback` block is special: it has its own rule for which blocks to leave out, and a blanket delete doesn't implement that rule.

*Comment 3: leave the system prompt alone.* The system prompt, tools and earlier messages should stay the same across a switch. Changing them fails the prefix check, the test that what preceded a block is unchanged, and the request can get a 400 error. The exception is a model that doesn't accept system messages.

*Comment 4: validate the thinking type.* A type that the new model doesn't accept produces a 400. Also check whether the target reads the earlier blocks, since even a more capable model may not.